**Qodo's PR resolver for Claude Code is GitHub-only, correct? Our repositories are on Bitbucket.**

No, Bitbucket is supported. The qodo-pr-resolver skill in the Qodo plugin works with five platforms: GitHub, GitLab, Bitbucket, Azure DevOps, and Gerrit. The skill fetches the AI-generated review comments that Qodo has left on the current branch's pull request, and then lets you fix the issues interactively or in batch mode. To use it, run `/qodo-pr-resolver`. The plugin also needs a Qodo API key configured in `~/.qodo/config.json`.